A translation agency's project assistant puts word-count jobs on a shared work queue. The developer starts a four-minute stopwatch when Claude's request for a count arrives, but results returned near the end of that period still fail.

The stopwatch starts too late. In programmatic tool calling on the Claude API, Claude's code calls your tool from a code execution container (tool version `code_execution_20260120` or later; this assistant runs `claude-sonnet-5-6`) and waits. The pending call times out after about 4 minutes, counted from the moment the code makes the call. That moment comes before the paused response reaches the client, so the usable time is under 4 minutes. When it runs out, the call raises a `TimeoutError` inside Claude's code.

Set the worker's own limit comfortably below 4 minutes, counting queue time. The paused response's `expires_at` timestamp is no substitute, since it falls after the timeout.